**Q: What happens if none of the choices my command offers fit what the person wants? Do I need to add some kind of free-text fallback myself?**

There is nothing to add. With the AskUserQuestion tool, which Claude Code slash commands use to present questions with preset options, users can always choose "Other" and provide custom input. The plugin-dev command-development skill in `anthropics/claude-plugins-official` describes this option as automatic. For example, its basic setup template asks "Which deployment platform will you use?" and lists only AWS, GCP, Azure and Local. Someone deploying elsewhere can pick "Other" and give their own answer, even though the template never writes that option into its list.